Inner TLS, in MCP tunnels on Claude Platform (research preview), is terminated by the proxy container. The proxy does this with a server certificate signed by a certificate authority (CA) under the developer's own control. In the quickstart the CA certificate is the file `data/ca.crt`. The developer opens the tunnel detail page in the Claude Console, clicks **Add certificate**, and either uploads that file or pastes its contents. The **Needs certificate** badge beside the tunnel's name then disappears.